**Q: Why can't I rename the "Default Workspace"? I'd like to call it "prod". We're on Claude Models on Google Cloud (Anthropic managed).**

The Default Workspace is the exception to renaming and archiving. Setup for Claude Models on Google Cloud (Anthropic managed) creates your Anthropic organization with that single workspace, and it can be neither renamed nor archived.

To get a workspace called "prod", create a new one. Click **Open Claude Console** on the Claude page in the Google Cloud console, then go to **Settings > Workspaces**. That page is where you add workspaces, and it also lets you rename or archive any workspace other than the Default Workspace. Among the three predefined IAM roles, only `roles/claude.admin` on the project lets you open the Claude Console.